A trivia-question bank builder has a model dropdown and an "extra-long file" checkbox. The developer wants the checkbox greyed out for any model not known to write past the usual length.

The feature behind that checkbox is a beta on the Message Batches API: up to 300k output tokens when the `output-300k-2026-03-24` beta header is sent. These models support it:

- Opus: Claude Opus 5.5, Claude Opus 5, Claude Opus 4.8, Claude Opus 4.7, Claude Opus 4.6
- Sonnet: Claude Sonnet 5.5, Claude Sonnet 5, Claude Sonnet 4.6
- Haiku: Claude Haiku 5.5

Enable the checkbox for those nine, and route checked jobs to the Message Batches API with the header, because the larger limit does not describe the synchronous Messages API. Claude Opus 5.6, Claude Sonnet 5.6 and Claude Fable 5.2 are not on this list, so a rule such as "newer than Opus 4.6" would be wrong.